"Evals for AI Agents", a webinar from Anthropic's Applied AI team, shows three things done by the teams that Applied AI works with. It covers how those teams evaluate agents end to end, how they decide quickly whether a new model is worth switching to, and how they stay confident that their product performs at the level customers expect.